**I assumed Claude's WordPress plugin only creates brand-new sites. Is that right?**

No, it also handles sites that already exist. The WordPress plugin's listing in the Claude marketplace names five kinds of work that you can do on a site you already have: refining pages, updating menus, connecting a domain, checking your traffic and updating your design. One of the listing's suggested opening prompts is written for this case: "Help me improve my existing WordPress site." The listing says the plugin works with any site built on WordPress.com or through the Jetpack plugin.